A chess-analysis site has a "go deeper" button that gives Claude more room to reason about a position midway through a conversation. Logs show that pressing it makes the API process the game discussion afresh, although no message text changed.

The cause is how thinking interacts with prompt caching on the Claude Messages API. The thinking configuration is rendered into the prompt, so altering it alters what the cache has to match. Switching thinking modes, or changing the budget in extended mode, invalidates cached message prefixes and can invalidate cached system prompts and tools as well. Rewiring the button to change `output_config.effort` is no sure escape, because changing that value can do the same.

To preserve cache hits, pick the thinking parameters and effort value when the conversation starts and keep them constant. If the button stays, expect a new cache write after each change.